**Checking a plugin marketplace from a build job**

Oluwaseun assembles his company's add-on catalog and wants an automated check to catch mistakes. So far he has relied on a home-made lint script built from his own guesses about what is valid.

The Anthropic TypeScript SDK has two beta methods for validating a plugin marketplace, both under `client.beta.organization.pluginMarketplaces`. `validateArchive` posts to /v1/organizations/plugin_marketplaces/validate_archive, and `validateRepository` posts to /v1/organizations/plugin_marketplaces/validate_repository. He picks the first for an archive and the second for a repository. Neither has a marketplace ID in its path, and each takes just a parameters object.

```ts
const fromArchive = await client.beta.organization.pluginMarketplaces.validateArchive({ ...params });
const fromRepo = await client.beta.organization.pluginMarketplaces.validateRepository({ ...params });
```

Both return a `BetaPluginMarketplaceValidationReport`, so his build job needs only one function for reading the result. `client` is the SDK client, and `params` stands for each request's parameters.